**`sources.model.slack_workspace` and `sources.reply_mode.slack_workspace`**

`slack_workspace` is the workspace settings level under `sources.model` and `sources.reply_mode`, the attributes that tell where a Claude Tag Slack channel's model and reply mode come from. It belongs to the `anthropic_beta_claude_tag_slack_channel` data source in the Anthropic Terraform provider. Its only attribute is `slack_workspace_id`, a read-only string holding the workspace's identifier, which starts with `slws_`.

```
sources.model.slack_workspace.slack_workspace_id        # "slws_..."
sources.reply_mode.slack_workspace.slack_workspace_id   # "slws_..."
```